One-to-one DMs with Claude Tag, meaning direct messages between one person and Claude in Slack, run on that person's own Claude account. They don't run on the organization's agent. The same split applies to the services Claude can reach: in a one-to-one DM, Claude uses the connectors on the user's own Claude account rather than the channel connections.